An engineer at a transportation agency reported a problem with Claude Desktop, and the help desk replied asking for technical details from the app. He started taking screenshots, but Claude Desktop can produce a diagnostic report for this purpose. As a Claude for Government user, he opens Claude Desktop, goes to **Help > Troubleshooting > Generate Diagnostic Report**, and clicks **Export to file**. His laptop runs Windows, and on Windows and Linux the **Help** menu is inside the application menu (☰). Before he attaches the exported file to his ticket or shares it, he should review what the report contains, so that he knows what he is sharing.